**Q: I can't upload my patient dataset, so Claude can't help with the analysis, right?**

It can, without seeing any of the data. Claude Academy's beta course AI Fluency for Scientists has you start a new claude.ai chat and describe only the columns, such as age, sex, treatment group (A or B), a blood marker at the start and at 12 weeks, and dropout. You then ask for invented data in that format:

```
Make up a stand-in file with 40 rows in this format. Then write code that compares the change in the marker between the two groups, and test it on the stand-in file. Tell me how to run the same code on my real file, on my own computer, outside Claude.
```

Swap in your own columns. Before pasting errors or results back, check them for restricted data.